A chess-coaching tool shows both how the coach reasoned about a position and what move it recommends. The TypeScript code reads `event.delta.text` on every streamed chunk, and the reasoning never appears.

Reasoning and answer text use different fields in a Claude API stream. Both arrive as `content_block_delta` events, which carry incremental pieces of content, and `event.delta.type` distinguishes them. For a `thinking_delta` the content is in `event.delta.thinking`. For a `text_delta` it is in `event.delta.text`. The fix is to switch on the delta type and read the matching field.

```typescript
const stream = client.messages.stream({
  model: "claude-opus-5-6",
  max_tokens: 64000,
  thinking: { type: "adaptive", display: "summarized" },
  messages: [{ role: "user", content: "Suggest a plan against the Sicilian Defence" }],
});

for await (const event of stream) {
  if (event.type === "content_block_delta") {
    switch (event.delta.type) {
      case "thinking_delta":
        process.stdout.write(event.delta.thinking);
        break;
      case "text_delta":
        process.stdout.write(event.delta.text);
        break;
    }
  }
}
```

On Claude Opus 5.6, `display: "summarized"` is needed, because thinking text is empty by default.